The sample-comparison reference is a file in the Team Chat skill of the partner-built Zoom plugin, which sits in Anthropic's knowledge-work-plugins GitHub repository at `partner-built/zoom-plugin/skills/team-chat/references/sample-comparison.md`. It is a quick matrix for choosing the right Zoom Team Chat or chatbot sample shape before building an integration. Four shapes appear as its rows: minimal webhook bot, full chatbot sample, LLM-enhanced bot and multi-language sample. Each row says when the shape is best, what its strengths are and what to watch out for.